Errors that slip past self-verification, where the solver checks its own proof, are the target of a method called adversarial verification: fresh-context verifiers go after a proof with specific failure patterns in mind. This is the method that the Claude marketplace listing on claude.com attributes to the Math Olympiad plugin for IMO, Putnam and USAMO problems. In the listing's words, "Fresh-context verifiers attack proofs with specific failure patterns."